**Q: The shell commands embedded in my Claude Code slash command never run. My guess is that `allowed-tools` is the thing to look at. Fair?**

That guess matches the first of three checks in the plugin-dev command-development testing guide (anthropics/claude-plugins-official) for bash commands that are not executing. `allowed-tools` is a field in the command file's YAML frontmatter, so search for it there. Next, verify the bash execution syntax, an exclamation mark followed by a backtick, with grep. Finally, run the underlying command manually.

```bash
# Check allowed-tools
grep "allowed-tools" .claude/commands/my-command.md

# Verify command syntax
grep '!\`' .claude/commands/my-command.md

# Test command manually
date
echo "test"
```

Here `date` and `echo "test"` are the guide's sample commands, so substitute the ones that your file runs.